**`medium` and `high`: default effort by Sonnet model**

`medium` is the effort level that Claude Sonnet 5.6 uses when a request doesn't choose one, and `high` fills that role on Claude Sonnet 5.5. An application that migrates and wants to remain at `high` must set the level explicitly. The level names aren't a fixed measure across models, since the same level doesn't correspond to the same amount of thinking on each. Developers should try several levels against their own tasks.